**Reviewing and changing a plugin's installation settings**

Noor administers tools for a chain of fitness studios. She is scripting a rollout that reads how an add-on is currently set to be installed, changes one entry and clears another.

The Anthropic TypeScript SDK groups these beta calls under `client.beta.organization.plugins.installationSettings`. Each setting is addressed by a target, the last segment of its path.

- `list(pluginID, { ...params })` is GET /v1/organizations/plugins/{plugin_id}/installation_settings and returns `BetaPluginInstallationSettingsPageCursor`.
- `update(target, { ...params })` is POST /v1/organizations/plugins/{plugin_id}/installation_settings/{target} and returns `BetaPluginInstallationSetting`.
- `remove(target, { ...params })` is DELETE on that same target path and returns `BetaDeletedPluginInstallationSetting`.

The first argument differs among them. Noor passes the plugin ID to `list`, but she passes the target to `update` and `remove`. The method for clearing a setting is named `remove`, and `{ ...params }` stands for each request's parameters.